For a business school assignment, Mateo has to find a company where lower running costs were followed by fast customer growth, and he needs both the numbers and the claimed link between them.

Pulpit AI, which turns pastors' sermons into multiple pieces of content, fits the brief. According to Anthropic's Pulpit AI case study, the company's customer base increased 200% within three months of integrating Claude. The case study also names a cause. Founder and CEO Michael Whittle said costs fell 80% overnight when Pulpit AI integrated Claude Sonnet, and the case study states that this cost reduction fueled the rapid growth.

In his paper, Mateo should cite the three-month window alongside the 200% figure and present the link between savings and growth as the case study's attribution.